**The `system/api_retry` event in Claude Code**

`system/api_retry` is an event in the `stream-json` output of `claude -p`, with `type` set to `"system"` and `subtype` set to `"api_retry"`. Claude Code emits it before retrying an API request that failed with a retryable error, and a custom interface can use it to display retry progress. One exception applies on v2.1.246 or later: when a `401` or `403` rejects an `apiKeyHelper` credential, the first two retries happen quietly. The event appears from the third consecutive retry onward, and the quiet retries still count toward `attempt`.